Several failed eval cases for a Claude-powered genealogy research assistant confuse a father and a son who share a name. The quick fix on the table is to paste those family records into the system prompt along with the right answers.

Eval hill-climbing (`/claude-api hillclimb`) handles this differently. The analyzer, the role that reads failed transcripts and proposes each round's change, does two things. It cites the traces that motivate the change, so the proposal rests on identifiable evidence. And its prompt edit describes the failing behavior instead of pasting in the content of the failed cases. For the genealogy assistant, the edit might say to check dates before treating same-named people as one person, with no names or records copied from the eval. The proposal then points to the specific traces in which the mix-up occurred.